Background sessions in Claude Code, when opened from agent view or with `claude attach`, always use fullscreen rendering, the research preview display mode. To show the session, the attaching terminal enters the alternate screen buffer, and the classic renderer has no scrollback or mouse handling in that buffer. For this reason neither the `tui` setting nor the `CLAUDE_CODE_DISABLE_ALTERNATE_SCREEN` environment variable applies to these sessions.